# Planning Checklist: Customizing a Claude Code Base Action Step and Using Its Results

Use this list when building a custom GitHub Actions workflow on `anthropics/claude-code-base-action`, the action that installs and runs Claude Code with the inputs you give it.

**Before the run**

1. Decide whether you need your own Claude Code binary. If so, set `path_to_claude_code_executable`. A bare name with no slash in it is searched for only on `PATH`.
2. If you have a custom Bun executable, give its path in `path_to_bun_executable`.
3. For a project with lock files, consider `use_node_cache`, which enables caching of Node.js dependencies and stays `'false'` until you change it.
4. Put the Git URLs of any plugin marketplaces to install in `plugin_marketplaces`, one per line.
5. Put the names of the Claude Code plugins to install in `plugins`, also one per line.
6. If a later part of the workflow needs structured fields, include `--json-schema` in `claude_args`, the input for extra Claude CLI arguments.

**After the run**

7. Read `conclusion` to learn whether Claude Code finished with 'success' or 'failure'.
8. Look at `execution_file` for the path of the JSON file that contains the execution log.
9. Take the structured fields from `structured_output`, a JSON string filled when `--json-schema` was provided.
10. Keep `session_id` if the conversation should go on later, since `--resume` can use that ID to continue it.